`sampling/createMessage` in its basic form asks a Model Context Protocol (MCP) client to sample an LLM for a server. The request below carries one user message, model preferences, a system prompt and a token maximum. The client MAY ignore the preferences and MAY modify or omit the prompt. Sampling is deprecated as of protocol version 2026-07-28 (SEP-2577).

```json
{
  "method": "sampling/createMessage",
  "params": {
    "messages": [
      { "role": "user", "content": { "type": "text", "text": "What is the capital of France?" } }
    ],
    "modelPreferences": {
      "hints": [{ "name": "claude-3-sonnet" }],
      "intelligencePriority": 0.8,
      "speedPriority": 0.5
    },
    "systemPrompt": "You are a helpful assistant.",
    "maxTokens": 100
  }
}
```